**Q: I'm new to the Claude API and working in Ruby. What can I rescue when a call fails?**

The Ruby SDK defines its exception classes under `Anthropic::Errors::*`, one per kind of failure:

- 400: `BadRequestError`
- 401: `AuthenticationError`
- 403: `PermissionDeniedError`
- 404: `NotFoundError`
- 422: `UnprocessableEntityError`
- 429: `RateLimitError`
- 500 and above: `InternalServerError`
- network failure: `APIConnectionError`

The base classes are `APIStatusError` and `APIError`. Write each name with its namespace, so a bad or missing key that returns a 401 is handled with `rescue Anthropic::Errors::AuthenticationError`. Put the specific classes first and a base class such as `Anthropic::Errors::APIStatusError` after them.